**Building the agentic workflow for a code modernization**

Anthropic's article "How to prepare for AI-driven code modernization projects" (September 23, 2026) divides a modernization into six steps. The fifth, "Build and refine the agentic workflow," is where a team uses Claude Code to develop a customized dynamic workflow, which distributes the modernization across many smaller parallel subagent workstreams. The authors, Jonah Ezekiel and Lexie Tonelli, recommend starting with the code modernization plugin.

The workflow is built around three things settled earlier. The target is the tech stack and behavior the modernized code must have. The certificate lists the conditions a change must meet to count as correct. The promotion policy is the path by which certified changes reach production. All three belong on the file system or over MCP, where Claude can reach them, together with the codebase, the documentation, and any data sources or tooling the certificate calls for. That collection is the project's central knowledge base, and the authors say that once it exists, building the workflow is the easy part.

Subject-matter experts (SMEs) review Claude's work as needed. Codebase-specific skills and extracted rules are part of that review, which should happen before anything downstream relies on them. The team then refines the workflow by applying it to small parts of the codebase while SMEs examine three things: the changes produced, the agents' process, and the evidence that the certificate was met.

On handling defects, the article says: "You should modify the workflow, not each change, when issues surface." The aim is confidence that changes will meet the certificate almost everywhere at scale, and that reviewers will be comfortable merging them under the promotion policy.